A Model Context Protocol (MCP) client deciding how to use or display an object can draw on three pieces of information: who the data is meant for (`audience`), how important it is (`priority`), and when the resource last changed (`lastModified`). Any of the three can be absent, since none is required. The MCP schema for 2026-07-28 groups them in the type named `Annotations`.

```json
{
  "audience": ["user", "assistant"],
  "priority": 1,
  "lastModified": "2025-01-12T15:00:58Z"
}
```